44100 Hz is the wrong rate for raw audio sent through the Zoom Video SDK on Windows, and using it is a common mistake. Audio for a virtual microphone must always be at 32000 Hz, which FFmpeg produces with `-ar 32000`:

```cmd
ffmpeg -i input.wav -f s16le -ar 32000 -ac 1 output.pcm
```

The Zoom plugin's "Send Raw Audio" example lists this error under the heading "Wrong Sample Rate".